**Q: Someone told me a HIPAA-ready Enterprise plan means there are never any Security posture comments in storage. True?**

Not quite. On a HIPAA-ready Enterprise plan, comments usually cannot be saved, but any comment that was saved is stored. A comment is the written answer saved with an attestation on the Security posture page in claude.ai, and one saved before the comment-blocking settings applied stays stored while the page hides it. The attestation's other part, its fields, is stored on this plan too. Those fields include the control, the value (Completed, Accepted risk, or Failed), the dates, and the account of the person who attested. The plan does not shorten how long Anthropic stores the fields or a saved comment.